"It never complained before," says the maintainer of an IT helpdesk bot that shortens old log pastes in the history on each turn. The bot has run cleanly on Claude Sonnet 5, so she expects a move to Claude Opus 5.6 to be a one-line change.

A clean record on that model proves little. Claude Opus 5.6 runs a prefix check: when a thinking block is sent back, the `system` prompt, `tools`, and earlier messages must be unchanged, or by default the request returns a "bound to a different conversation" 400 error. That check doesn't run on Claude Sonnet 5, or on Claude Opus 5, 4.8, 4.7, 4.6, 4.5, or 4.1. On Claude Opus 5.5 and Claude Sonnet 5.5, the same request might return no error either.

Before switching, she should find each place the bot edits earlier turns and replace it with an append-only pattern.